The cold-start-interview skill of the ai-governance-legal plugin, in the anthropics/claude-for-legal repository, interviews an AI governance team and writes its practice profile, the configuration file that the plugin's other skills read. Once that file is written, the skill tells Claude to offer "Want to see what I can help with?" and, on a yes, to show a specific list of the plugin's capabilities. Claude skips the step if the user already named a concrete first task during the interview. By the skill's account, this one offer solves both the cold-start problem and the value-prop problem.